**Which CA script files go with which replacement**

Not every file from a run of the certificate authority (CA) script should be installed on a Claude Code self-hosted Agent Proxy. The files you take depend on which CA you are changing. The new `serving-ca.crt`, `tls.crt`, and `tls.key` belong to a serving CA replacement. The new `interception-ca.pem` and `interception-ca.crt`, and nothing else, are what you use when the CA being replaced is the interception CA.